MCP tools are the Model Context Protocol server primitive suited to extending what Claude can do. A tool adds a capability, and Claude can use that capability autonomously, because tools are model-controlled: the model determines when to call them. The other two primitives fill different needs, with resources supplying data to the app and prompts offering workflows to users.